A community radio station schedules its playlists with an agent on Claude Sonnet 5.5, hosted on Amazon Bedrock. The agent operates the station's playout software through the screen. A volunteer preparing the move to Claude Opus 5.6 searches the request builder and finds two strings she isn't sure about: `between_tools` and `computer_20251124`.

Neither should survive the migration. `between_tools` is a thinking type, and code going from Claude Sonnet 5.5 to Claude Opus 5.6 must remove it.

`computer_20251124` is the computer use tool that lets the agent drive the screen. On Amazon Bedrock, it must be replaced with the computer use toolset. That replacement applies to code starting from Claude Sonnet 5.5 or Claude Opus 5.5, while the `between_tools` step is listed only for Claude Sonnet 5.5. Since the swap changes `tools`, she should apply it in new conversations.